A tabletop campaign assistant sends each group's long world notes with every turn. Before a convention weekend, the developer estimates growth by summing all tokens into one number, and the total looks alarming.

Claude API ramp limits, which cap how fast an organization's token usage on a model can grow, aren't measured that way. Input tokens and output tokens are counted separately. For input, the rule matches cache-aware ITPM (input tokens per minute): `input_tokens` (uncached) and `cache_creation_input_tokens` (written to the cache) count, while `cache_read_input_tokens` don't.

With prompt caching on the world notes, repeat turns that read from the cache add only their uncached tokens on the input side. Many new groups starting together still count, since their notes are being written to the cache. Estimate output growth on its own.